**Q: Has Anthropic written anything on which Claude Code settings affect answer quality? I keep seeing a model option and an effort option.**

Yes. Lydia Hallie's article "Choosing a Claude model and effort level in Claude Code" was published on claude.com on July 7, 2026, and it covers those two controls. Hallie describes the model setting and the effort level as the two Claude Code settings that appear to "make the answer better." The article separates their jobs: the model setting picks the fixed weights, and so the overall capability range, while the effort level governs how much work Claude does on a request, including files read, tools used and steps taken before checking back in.